A leftover "Connect" button in the "Connectors" menu of Claude for Excel, PowerPoint, Word or Outlook clears once the add-in reloads. Restarting the Office application does this, and so does reloading the page in Office on the web. The stale button can linger in a running add-in on a third-party platform after an admin edits the OAuth sign-in setting of an MCP server's `mcp_servers` entry, the field named `discover`.